`set -u` makes Bash stop with `unbound variable` when a script expands an unset variable, which matters in wrapper scripts for Claude Code self-hosted runners (public beta, Team and Enterprise plans). Six runner-provided variables can be unset: `CCR_SESSION_ACCOUNT_EMAIL`, `CLAUDE_RUNNER_CLIENT_PLATFORM`, `CLAUDE_CODE_RUNNER_FORWARDER_ORIGIN`, `CLAUDE_CODE_REMOTE_SLACK_THREAD_URL`, `CLAUDE_CODE_REMOTE_SLACK_THREAD_TS`, and `CLAUDE_CODE_REMOTE_SLACK_CHANNEL_ID`. A wrapper using this option should expand each of them with a default:

```bash
"${CCR_SESSION_ACCOUNT_EMAIL:-}"
```